**Security paused MCP for our org in the Console. Can I use the downtime to test the OAuth credentials I just stored, and attach a new server to a live session so it's ready later?**

Neither will work yet. While an organization admin has the MCP (Model Context Protocol) connector turned off in the Claude Console, Claude Managed Agents (beta) fails both operations:

- Validating an MCP OAuth credential held in a vault, the registered collection of credentials that sessions reference by ID.
- Updating a session so that it gains an MCP server.

A failed validation during the pause therefore tells you nothing about whether the credential itself is good. Schedule both tasks for after the connector is back on. Amazon Bedrock has no such Console setting.